**`/advisor` on surfaces without a terminal picker**

The Claude Code `/advisor` command, which controls the deprecated advisor tool (a second model that Claude consults during a task), also works where there is no terminal picker: in non-interactive mode with `-p`, in the Agent SDK, in the desktop app, and over Remote Control. On those surfaces, pass a model to set the advisor:

```
/advisor opus
```

To turn it off, run:

```
/advisor off
```